**`tag_key_archived` and `invalid_tag_value` at a glance**

In the Claude Admin API's project tags feature (beta, header `ce-project-tags-2026-10-09`), both codes come with status `400` in `error.details.error_code`.

* `tag_key_archived`: the tag key itself is archived.
* `invalid_tag_value`: a value breaks one of the rules for values, so send a value that follows them.

Neither code says which tag caused it. Sending the tags one at a time finds out, but each accepted request takes effect.